**Explicitly switching thinking off on the second attempt after a Claude refusal**

*First request: no `thinking` field at all. On the fallback model I'd like it off for certain. Do I lose the credit?*

Normally you keep it. Fallback credit (beta) requires `thinking` to match between the refused request and the retry that redeems its token, but when the refused request omitted the field, the retry may send this:

```json
"thinking": {"type": "disabled"}
```

One combination is ruled out. A token from a `server-side-fallback-2026-07-01` request lets a retry leave out a field that the fallback model rejects, such as `output_config.task_budget`. If your retry uses that allowance, it can't also add the disabled `thinking` setting.